**Splitting markdown at `##` headers in Python**

A consistently formatted markdown document can be turned into Retrieval Augmented Generation (RAG) chunks by cutting wherever a newline is followed by `##` and a space. Python's `re.split` handles this with a single regular expression, though documents lacking that structure will not divide reliably. Claude Academy's "Claude with Amazon Bedrock" course wraps the call in a function named `chunk_by_section`:

```python
import re

def chunk_by_section(document_text):
    pattern = r"\n## "
    return re.split(pattern, document_text)
```